"Litecoin/Dogecoin (best guess)" is the label given to a 26–35-character address that begins with `D`, `A`, `L`, `M` or `ltc1` in the TRES contacts export. Other prefixes point to a single network: Cardano for `addr1` and `stake1`, BNB Beacon Chain for `bnb1`, Terra for `terra1`, Osmosis for `osmo1` and Cosmos for `cosmos1`. All of these are best-effort rules from the `tres-export-3rd-party-contacts` skill, part of the TRES Finance plugin for Claude Code.